An internal tools developer at a shipping company maintains a spending dashboard that calls the `usage_report` and `cost_report` endpoints of the Claude Enterprise Analytics API. He has heard they are now "legacy" and worries that the dashboard is about to go blank.

The label is accurate, but the endpoints still work. Since October 29, 2026, these are legacy APIs, and all remain supported:

- the Usage and Cost API
- the Claude Enterprise Analytics API endpoints `usage_report`, `cost_report`, `user_usage_report`, and `user_cost_report`

The same day brought the Usage and Cost Analytics API, in beta with the `analytics-usage-cost-2026-08-24` header, which reports token usage and cost for Claude Console and Claude Enterprise organizations. When he moves the dashboard, the guide for his case is "Migrate from the Claude Enterprise usage and cost reports". Integrations on the other legacy API use "Migrate from the Usage and Cost API".